**If an MCP client told my server about its capabilities a moment ago and now sends `{}`, can I keep using the earlier set?**

No. SEP-2575, the Model Context Protocol proposal created 2025-06-18 to make MCP stateless, gave the empty object a definite meaning: the client supports no optional capabilities. It does not mean "same as before".

The proposal also says servers MUST NOT infer a client's capabilities from prior requests. Your server reads `io.modelcontextprotocol/clientCapabilities` from the `_meta` of the request in hand and treats that value as the whole picture, whatever an earlier request declared. SEP-2575 is a historical record of the design as accepted, so compare it with the current MCP specification for changes made after finalization.